`helm upgrade` installs the old release in a Kubernetes rollback of self-hosted Claude Managed Agents. Deploy the server chart from the old archive's top directory:

```bash
helm upgrade cma-server kubernetes/server/chart --namespace cma-server -f cma-server-values.yaml --wait
```

After Helm succeeds, deploy the sandbox chart for each environment, using its own Helm release name, namespace and sandbox values file:

```bash
helm upgrade cma kubernetes/chart --namespace cma -f cma-values.yaml --wait
```

If you use autoscaling, the usual command doesn't start servers that were stopped.